Red appears in a TRES Finance rollup proposal report only for real problems, in the validation status. A rule that would consolidate a large volume of sub-transactions is a good outcome, so its HIGH impact badge is green, while MEDIUM is indigo and LOW is grey. Candidate rules dropped by the review gate are still visible to the user, listed in the report's skipped table. These conventions govern the HTML report that Claude writes under tres-rollup-rules, a skill in the TRES Finance plugin for Claude Code.